Hosting events and staying engaged are the two things that keep a local Claude community leader's membership going in Anthropic's program, and it continues for as long as both hold. Leaving need not be permanent, since a member whose circumstances change may step away and apply again once ready. Anthropic sets these terms for Claude Community Ambassadors.